**Allow for your organization always resets Enforce verdicts**

**Allow for your organization** is a claude.ai switch for Claude Enterprise Inference hooks, found under **Organization settings** on the **Data and privacy** page, in the **Inference hooks** section. Turning it on opens access to the settings page whose breadcrumb reads **Data and privacy / Inference hooks**. It also forces **Enforce verdicts** off each time. An organization that had enforcement running before and allows the feature again stays uninspected until it switches **Enforce verdicts** back on.